A recipe-writing site shows the agent's draft as it grows. To do so, its developer keeps a map of string builders and glues incoming fragments together by hand, with extra bookkeeping to track which fragment belongs to which message.

That code can go, because the Go SDK for Claude Managed Agents (under `client.Beta`) assembles live preview deltas, the partial pieces of an agent message, on its own. With the stream opened using `EventDeltas: []anthropic.BetaManagedAgentsDeltaType{"agent.message"}`, declare an `anthropic.BetaManagedAgentsEventAccumulator` and pass it each event:

```go
var acc anthropic.BetaManagedAgentsEventAccumulator
for stream.Next() {
    event := stream.Current()
    acc.Accumulate(event)
    if event.Type == "event_delta" {
        fmt.Println(acc.AgentMessageText(event.EventID))
    }
}
```

`acc.Accumulate(event)` is called on every streamed event, including those that are not deltas. Whenever an `event_delta` arrives, `acc.AgentMessageText(event.EventID)` gives the message text up to that point, which the site can render in place of its previous draft.